During a trial of a heart pump, a safety reviewer sees a dangerous complication occurring more often than the study plan predicted. The complication itself was known, so she questions whether it counts as unexpected.

The NIH/FDA protocol template in the clinical-trial-protocol skill (Anthropic's anthropics/healthcare GitHub repository) quotes the relevant term from 21 CFR 812.3(s). An unanticipated adverse device effect is any serious adverse effect on health or safety, or any life-threatening problem or death, caused by or associated with a device, if it "was not previously identified in nature, severity, or degree of incidence in the investigational plan or application (including a supplementary plan or application)". Degree of incidence is listed, so an unforeseen frequency can qualify. The term also covers any other unanticipated serious problem associated with a device that relates to the rights, safety or welfare of subjects.